**We share one `AnthropicClient` across our C# service. Must I construct a second client whenever a single call needs different settings?**

There's no need. The Anthropic C# SDK lets you set `MaxRetries`, `Timeout`, `StreamIdleTimeout` and `ResponseValidation` in two places: on the `AnthropicClient` itself, or through `WithOptions`. The second route reuses the same connection and thread pools and leaves your shared client unchanged.

```csharp
using Anthropic;
using Anthropic.Models.Messages;

AnthropicClient client = new();

MessageCreateParams parameters = new()
{
    MaxTokens = 1024,
    Messages = [new UserMessageParam { Content = "Hello, Claude" }],
    Model = Model.ClaudeOpus5_6,
};

var message = await client
    .WithOptions(options =>
        options with { MaxRetries = 3 }
    )
    .Messages.Create(parameters);
```

The other options follow the same shape. Put `Timeout = TimeSpan.FromSeconds(42)` or `ResponseValidation = true` inside the braces of the C# `with` expression.